**Q: Am I right that Claude.ai's January 2026 OAuth discovery change is aimed at MCP servers that skipped PRM and counted on metadata being found under their own path?**

A: Yes. The draft announcement in Anthropic's anthropics/claude-ai-mcp repository identifies the affected group as Model Context Protocol (MCP) servers that relied on path-aware authorization server metadata discovery instead of implementing Protected Resource Metadata (PRM). The URL pattern in question is:

```
/.well-known/oauth-authorization-server/{path}
```

Effective January 8, 2026, Claude.ai no longer attempts that lookup for servers without PRM. Root-based discovery at `/.well-known/oauth-authorization-server` is unchanged, and path-aware discovery continues to work when PRM supplies an authorization server URL with a path.